An analyst inherits coverage of a company from a colleague who has moved teams. The forecast assumes a certain growth rate, and she needs to learn why it was chosen and where the historical numbers came from.

A model built under Task 2 (Financial Modeling) of the initiating-coverage skill, from Anthropic's anthropics/financial-services repository, is meant to carry those answers inside the workbook. Its documentation standards set four requirements. Assumptions are documented with their rationale, in blue text cells with comments; blue is the color the skill uses for hardcoded inputs. Data sources are noted in cell comments or in a notes section within the tabs. Complex calculations are explained with comments. The methodology is described.

To trace the growth rate, she would open the comment on its blue cell. To trace a historical figure, she would check that cell's comment or the notes on its tab.